The values `2026-10-21` and `managed-agents-2026-04-01` both appear in Anthropic's example call that lists a session's threads with the beta Managed Agents API of the Claude API on Amazon Bedrock. The date string goes in the `anthropic-version` header. The Managed Agents beta value goes in `anthropic-beta`, a header typed as an array of AnthropicBeta values. List Session Threads marks each header as optional. In curl they are written as:

```bash
-H 'anthropic-version: 2026-10-21' \
-H 'anthropic-beta: managed-agents-2026-04-01'
```